Gap Check is Step 4 of the six steps applied to each document section in the doc-coauthoring skill, a collaborative writing workflow for Claude in Anthropic's anthropics/skills repository. It falls between Curation, where the user picks which brainstormed points to keep, remove or combine, and Drafting, where the text is written. In this step Claude asks whether anything important is missing for that section, based on what the user selected.